**If I want my MCP server to work for agents on phones, in browsers and in the cloud, I need to make it remote, correct?**

Correct. Among its design patterns for Model Context Protocol (MCP) servers, published April 22, 2026, Anthropic recommends building remote servers for maximum reach. It says a remote server is the only configuration that runs across web, mobile and cloud-hosted agents, and that it is what every major client is optimized to consume. In Anthropic's framing, going remote is what gives a server distribution, letting agents use your system wherever they run.